**Marketing claims (category 7)**

Marketing claims is the seventh category of the Eight-Category Launch Review Framework in Anthropic's product-legal plugin. The key question is "Any claims that need substantiation?" Unlike most categories, it carries no checklist of its own and refers instead to the marketing-claims-review skill. It is auto-skipped when a launch has no marketing component, and the framework's examples of that are a silent launch, an internal feature and a flag flip.